**Briefing: tools in the Claude overview demos**

Anthropic's Claude product overview page illustrates its sample tasks step by step, naming the tool used at each step. Each task is shown running on "Opus High." The tools include Google Calendar, Slack, Gmail, Google Drive, Microsoft Word, Microsoft Excel, Microsoft PowerPoint, Amplitude, Google BigQuery, Salesforce, Gong, CourtListener and Everlaw. The sales and legal demos show how they combine.

**Salesforce** supplies account history and open deals for a pre-call brief, which Claude completes with the deal thread from Slack. It also supplies the seat and usage exports behind a QBR deck built in PowerPoint.

**Gong** holds the week's call transcripts and notes. Claude matches five transcripts to three open Salesforce opportunities and drafts 11 field updates across next steps, notes, methodology and competition. The updates stay unsaved, since the request said, "Show me the changes before saving."

**CourtListener** is where Claude pulls cases and verifies citations during case-law research, before drafting a memo in Word on how the controlling precedent applies to the user's matter.

**Everlaw** provides 187 documents tagged to a witness. Claude builds a chronology first, then lays out deposition questions in Excel across five topics. The user asked for one row per question with the supporting document cited.

**Google Drive** stores the legal playbook in the contract demo. Claude checks a returned MSA against it, redlines clauses in Word, and flags the ones on which the playbook is silent.